`task_budget.total` is a Claude Messages API parameter that goes inside `output_config`. It tells Claude its cumulative output budget across all turns and compactions (the server-side summaries of a long history), so that the model can pace itself instead of giving up early. The Claude Cookbook's Python agentic search harness sets it to 3,000,000 tokens for `claude-sonnet-5-5` and sends the beta `task-budgets-2026-03-13`.

```python
OUTPUT_CONFIG = {
    "effort": "max",
    "task_budget": {"type": "tokens", "total": 3_000_000},
}
```